A developer at a recruiting agency notices that her people-search tool accepts one-letter queries, requests for thousands of rows and fields she never defined. She wants such input rejected before any search runs.

Her MCP server uses v1 of `@modelcontextprotocol/sdk`, so she turns to the complete example in the v1 Node/TypeScript guide of Anthropic's mcp-builder skill, a server for a made-up Example Service. It validates input with a Zod schema: `query` takes 2 to 200 characters, `limit` is an integer from 1 to 100 defaulting to 20, `offset` is an integer of at least 0 defaulting to 0, and `response_format` defaults to markdown. `.strict()` forbids extra fields. The version below omits the `.describe()` calls.

```typescript
enum ResponseFormat {
  MARKDOWN = "markdown",
  JSON = "json"
}

const UserSearchInputSchema = z.object({
  query: z.string()
    .min(2, "Query must be at least 2 characters")
    .max(200, "Query must not exceed 200 characters"),
  limit: z.number().int().min(1).max(100).default(20),
  offset: z.number().int().min(0).default(0),
  response_format: z.nativeEnum(ResponseFormat)
    .default(ResponseFormat.MARKDOWN)
}).strict();
```